The Post-hoc Analyzer agent in the skill-creator plugin writes a JSON analysis of a blind comparison between two skills, and three of its keys hold nested objects. `comparison_summary` contains `winner`, `winner_skill`, `loser_skill` and `comparator_reasoning`. `instruction_following` contains a `score` and an `issues` list for both `winner` and `loser`. `transcript_insights` contains `winner_execution_pattern` and `loser_execution_pattern`. The template's summary object reads:

```json
"comparison_summary": {
  "winner": "A",
  "winner_skill": "path/to/winner/skill",
  "loser_skill": "path/to/loser/skill",
  "comparator_reasoning": "Brief summary of why comparator chose winner"
}
```